A freelance developer on a Claude subscription expects everything in Claude Code to stay cached for an hour, yet the helpers he delegates to seem to lose their cached context much sooner. The cause is how Claude Code assigns a TTL, the prompt cache's lifetime, by bucket.

Within a plan's included usage, the main conversation gets one hour by default. Subagents fall outside the main-conversation bucket, so they get five minutes even on a subscription until he chooses a longer TTL.

He can set `subagentPromptCacheTtl` to `1h`, or set the environment variable:

```bash
export CLAUDE_CODE_SUBAGENT_PROMPT_CACHE_TTL=1h
```

Both controls require Claude Code v2.1.242 or later, and they apply to the whole bucket of requests outside the main conversation.